"If we link the assistant to our Microsoft work tools, where does that link actually run?" asks Tobias, who manages a hotel group's back office and is filling in a list of which software pieces run on employees' computers and which run elsewhere.

The hotel group uses Claude Desktop through Google Cloud. In Anthropic's beta of Claude Desktop on AWS, Google Cloud, and Microsoft Foundry, announced June 22, 2026, a Microsoft 365 connector, the piece that links the app to Microsoft 365, can run entirely on the device. Tobias can record it as a component able to run wholly on each employee's computer. He should keep it in a separate row from inference, the model's processing of requests, because in this setup inference goes through the cloud provider the organization configures, which for his company is Google Cloud.